**Adspirer Search Ads: An Agent for Paid Search**

Paid search is advertising shown alongside search engine results. It is often called PPC, short for pay-per-click, and the wider discipline is search engine marketing (SEM). Adspirer Search Ads is a plugin listed on the Claude marketplace at claude.com that acts as a PPC and paid search agent for two platforms, Google Ads and Microsoft Advertising (Bing Ads). It researches competitors' ads, and it plans search advertising campaigns, launches them and runs them autonomously.

The marketplace listing presents Adspirer as an AI performance marketer for SEM that "works like a member of your team." Users create campaigns by conversing with it rather than by working in dashboards. The listing illustrates this with the objective "more demos under a $50 cost-per-lead," which it says Adspirer turns into well-structured search campaigns before continuing to work after launch.

Autonomy comes with a stated division of roles. Strategy is set by the user, who also approves the moves. Every new campaign begins in a paused state, and the listing gives this as the reason that "nothing goes live without you."

The team that Adspirer joins can be of two kinds. The plugin is built for in-house teams and for PPC agencies, and it manages multiple brands and client accounts.